# How to write WAF rules for MCP Events webhooks

The Events extension for the Model Context Protocol, specified in SEP-3415 (created 2026-10-05, status Final), lets a server POST signed events to a callback URL. When a web application firewall (WAF), API gateway or ingress controller fronts that URL, its static rules can rely on a fixed delivery profile.

1. **Admit `POST` with `application/json`.** Deliveries use no other HTTP method, and that is their `Content-Type`.
2. **Pre-filter on four headers.** Every delivery carries `webhook-id`, `webhook-timestamp`, `webhook-signature` and `X-MCP-Subscription-Id`. The WAF MAY drop a request that lacks any of them. This is only a cheap filter; the HMAC signature is the real security boundary.
3. **Size the body limit around 256 KiB.** Servers SHOULD keep bodies at or under that size, and an intermediary or receiver MAY answer larger ones with `413 Payload Too Large`. The server MUST treat `413` as non-retryable for that event.
4. **Terminate TLS at the edge if convenient.** `delivery.url` has to be `https`, but intermediaries MAY terminate TLS. The HMAC covers the raw body and the timestamp, so verification never depends on end-to-end TLS.
5. **Leave User-Agent out of security rules.** The extension does not specify one, and WAF rules SHOULD NOT use user-agent matching as a security control. SEP-3415 noted that a standard format was under discussion in SEP-1336, and that deliveries would follow it if adopted.
6. **Add source IP allowlisting as defence in depth.** A server MAY publish CIDR strings on its Server Card, in `egressIpRanges` under `remotes[].extensionsInfo["io.modelcontextprotocol/events"].webhooks` (this location depends on ext-server-card#55). Servers with no Server Card SHOULD document their ranges out of band. Without stable ranges, as with serverless or dynamic NAT, HMAC alone is sufficient.